**Credential protection in the Claude for M365 add-in**

The Claude for M365 add-in stores sign-in credentials on the user's device without encrypting them. For the copy kept in browser storage, the protective boundary is the operating system account. A standard account on the same machine is unable to read that copy, while an administrator account is able to. Where the device uses disk encryption, that encryption covers the device at rest.